**The pre-registered quality floor and the shape it draws**

A pre-registered quality floor is the minimum eval quality fixed before a Claude cost search begins. Applied to a grid with model tiers as capability-ordered rows and effort rising across the columns, it separates acceptable cells from the rest. Since quality rises, weakly, along both axes, the acceptable cells form an upper-right region. The cheapest of them sits near that region's lower-left boundary, and a staircase walk follows that boundary.